SurveyMonkey's plugin for Claude has four tools devoted to collecting and analyzing survey responses. The tool `create_weblink_collector` is on the collection side. The other three retrieve response information and are called `get_response_count`, `get_responses` and `get_response_summary`. They are among the 20 tools named on the plugin's Claude marketplace listing, which describes the integration as a way to design surveys, collect responses and analyze results.